**A reply that doesn't unblock the session**

If you sent a message from the peek panel and the Claude Code background session is still blocked, check what it's waiting for. Questions accept peek replies, but dialogs don't: a permission prompt, a sandbox prompt, or an MCP server's request for input isn't answered by anything you type there. The fix in agent view, which is in research preview, is to attach to the session. Make sure the reply input is empty, then press `→`.